# Worked example: moving Claude Code self-hosted runner flags into environment variables

An operator runs the self-hosted runner, which executes Claude Code cloud sessions in a self-hosted environment (public beta on Team and Enterprise plans). She wants to move this command's settings into Helm values where possible.

```bash
claude self-hosted-runner \
  --environment-secret-file /etc/runner/secret \
  --exit-if-unused-min 10 \
  --health-port 9090 \
  --git-host-rewrite git.example.com=git.internal.example.com \
  --git-ssh-rewrite ssh-only.example.com \
  --log-level debug
```

`--exit-if-unused-min 10` exits the runner after ten minutes of polling with no work ever assigned, for autoscaler scale-down, and the default `0` disables that exit. Its variable is `SELF_HOSTED_RUNNER_IDLE_SHUTDOWN_MS`, which takes milliseconds, so ten minutes becomes `600000`.

`--health-port 9090` moves the `/healthz` and `/metrics` listener off its default port, `8080`. It maps to `SELF_HOSTED_RUNNER_HEALTH_PORT`, and a value of `0` would disable the listener.

```yaml
SELF_HOSTED_RUNNER_IDLE_SHUTDOWN_MS: "600000"
SELF_HOSTED_RUNNER_HEALTH_PORT: "9090"
```

Three settings stay on the command line because they have no variable. `--git-host-rewrite` handles split-horizon DNS; here it clones `https://git.example.com/...` sources from `https://git.internal.example.com/...`. `--git-ssh-rewrite` serves SSH-only git hosts; here it turns `https://ssh-only.example.com/...` into `git@ssh-only.example.com:...` before cloning. Both are unset by default, and she repeats either flag for each additional host. `--log-level` accepts `info` (the default) or `debug`.

She then deletes the two migrated flags from the command, because a flag takes precedence over its environment variable when both are set.